**A planning conversation: does "stable" mean we should build on extended thinking?**

Two engineers were planning a Claude integration that had to run on more than one cloud.

Noor started with availability. "Extended thinking is marked stable everywhere we might deploy: the Claude API, Claude Platform on AWS, Amazon Bedrock and its bedrock-runtime variant, Microsoft Foundry, and Claude Models on Google Cloud, whether Anthropic managed or Google managed."

"That covers platforms," Teo said. "The setting itself is deprecated. It exists for earlier models, and its purpose is to give Claude a fixed thinking budget with `budget_tokens` where adaptive thinking isn't available."

Noor asked which models accept it. Teo named five IDs: `claude-haiku-4-5-20251001`, `claude-sonnet-4-6`, `claude-opus-4-6`, `claude-opus-4-5-20251101` and `claude-mythos-preview`.

"Claude Opus 4.6 is on that list, so our tool-calling agent could use a budget there," Noor said.

Teo pointed out a catch. With extended thinking, Claude thinks after tool results only when the request carries the `interleaved-thinking-2025-05-14` beta on a model where interleaving works, and otherwise thinks once at the start of the turn. Claude Opus 4.6 ignores that beta, so an agent on it needs adaptive thinking to think between tool calls.

They wrote down two decisions. Calls to a supported model where adaptive thinking isn't available would keep `budget_tokens`. The other calls that set a budget would be migrated, which means moving them to adaptive thinking and effort.